**Q: I'm fairly new to OAuth. My Zoom integration returned error 4735, and I assume that just means the one-hour access token ran out, so I can refresh and carry on. Is that right?**

No, 4735 concerns the refresh token. According to the OAuth token lifecycle guide in the partner-built Zoom plugin (in Anthropic's knowledge-work-plugins repository), Zoom OAuth error 4735 is "Invalid refresh token". A refresh token is the credential your app uses to get new access tokens without asking the user again. The error means that this token either expired or was rotated. Rotation is Zoom's practice of returning a new refresh token on every refresh and invalidating the old one. The action the guide lists for 4735 is that the user must re-authorize your app.